**Q: Our company uses Claude through Google Cloud Vertex AI and nobody has individual Claude accounts. Is there a tool that sets up the Excel and Word add-ins for everyone, or do I build it all by hand?**

A: Use the `claude-for-msft-365-install` plugin. It configures and deploys the Claude for M365 Office add-in across an organization that reaches Claude through a third-party platform: an LLM gateway, Amazon Bedrock, Google Cloud Vertex AI or Microsoft Foundry. One guided flow provisions cloud resources, generates the add-in manifest and obtains admin consent. Cloud resource provisioning applies only to the Bedrock direct and Vertex AI direct paths, where the add-in calls that provider itself, so it applies to you if you connect to Vertex AI directly. When the wizard completes, the add-in is ready for tenant-wide deployment.